**I know my users better than anyone. Why wouldn't my own examples be representative?**

Examples written off the top of your head usually skew toward what is salient to you, which is different from what is frequent in real traffic. The memorable request comes to mind sooner than the routine one.

They are still worth writing. When building an eval for a Claude-powered app, jot down five to ten examples and treat them as a seed, not the whole set. Hand-written inputs rank third as a source, behind production logs and behind bug reports or support tickets, so check those first. Real examples from you also anchor synthesized variations if you need more cases. A first eval should have somewhere between fifteen and a hundred inputs.